**Secrets created, manifests reviewed. What do I run now to bring up the Claude Enterprise MCP tunnel with Helm and know that it rolled out?**

Chain the install and the rollout check, using Helm 3.19 or later and the chart version and digest you verified:

```bash
helm install mcp-tunnel \
  oci://us-docker.pkg.dev/anthropic-public-registry/charts/tunnel:<chart-version>@<chart-digest> \
  -n mcp-tunnel \
  -f values.yaml &&
  kubectl -n mcp-tunnel rollout status deployment/mcp-tunnel
```

The first argument after `helm install` is the release name, and it has to keep `mcp-tunnel` in it. The `kubectl` line watches the rollout of the `mcp-tunnel` deployment. If a script fills in the digest, make it stop on an empty value, because Helm would install whichever chart the registry serves.